**Q: Someone on my team keeps mentioning "Claude Tag." I'm new to all this. What is it, and can anyone use it?**

Claude Tag is @Claude living in a team's Slack channels, so people work with it by mentioning @Claude where they already talk. Anthropic's On-Call Kit (the GitHub repository anthropics/oncall-kit) uses it to put Claude in an incident channel, where it investigates alerts and posts a first-pass diagnosis for a human to act on. As for who can get it, the kit's TAG-SETUP.md says Claude Tag is available on two plans: Claude Team and Claude Enterprise.